`memory_store` is a resource type that works on a Claude Managed Agents (beta) scheduled deployment even when the deployment targets a self-hosted environment. Two conditions apply in that case. An SDK worker is required, and the store has to be attached through the API or SDK. The Console is not a route for this, since its deployment form offers no memory stores for self-hosted environments. `file` and `github_repository` resources, by contrast, need a cloud environment.